**`prefix_mismatch_behavior: "error"`**

`"error"` is one of two values for `thinking.block_binding.prefix_mismatch_behavior` in the Claude API, and it requires the `thinking-binding-controls-2026-08-01` beta header. With it set, a request is rejected when it replays a thinking block whose conversation prefix has changed. On Claude Sonnet 5.5 that prefix consists of the system prompt, the `tools` array and every earlier message. Rejection with a 400 is already the default for accounts created on or after August 31, 2026. The Python SDK `thinking` argument for `client.beta.messages.create` looks like this:

```python
thinking = {
    "type": "adaptive",
    "display": "summarized",
    "block_binding": {"prefix_mismatch_behavior": "error"},
}
```